A portfolio manager reads a draft note saying revenue came in above expectations and margins below, and she sends it back with one word: why? Step 5 of the earnings-analysis skill's workflow, in the earnings-reviewer plugin of Anthropic's financial-services repository, is a beat/miss analysis that requires an explanation for each key metric that beat (came in above estimates) or missed (came in below).

For a beat, it poses four questions. What drove the outperformance? Was it one-time or sustainable? Did management guide higher going forward? How does this impact the thesis?

A miss gets a different four. What went wrong? Was it company-specific or industry-wide? Is management taking corrective action? How does this impact the thesis?

Both lists end on the investment thesis, so the revenue beat and the margin miss in her draft would each be tied back to the case for the stock.